# How to build a trial record from web search in Clinical Trial Forecast

Clinical Trial Forecast is a skill in Anthropic's anthropics/life-sciences repository that estimates the probability that a registered clinical trial meets its goal. Its reference file `clinical-trial-forecast/reference/sources.md` tells Claude how to assemble a trial's record when the run has neither a registry connector nor web fetch but is allowed web search. An NCT id is the trial's registry identifier on ClinicalTrials.gov.

**Step 1: Search.** Start with the trial's NCT id. Once the trial's acronym or title becomes known, search for that as well.

**Step 2: Fill fields from results only.** A field gets a value only when a search result states it. The registry's own page text comes first when a result shows it, and the sponsor's releases and publications come after that. Values are copied as given. Any field that no result states stays `null` or `[]`.

**Step 3: Write the record.** The file uses the `trial_record` shape defined in `reference/schemas.json`, with three provenance fields:

- `"source": "web search (not the registry)"`
- `"fetched_at"`, set in the usual way, from this command:

```
date -u +%Y-%m-%dT%H:%M:%SZ
```

- `"field_sources"`, which gives, for each field that was filled, the URL or URLs that state it.

**Step 4: Decide on `found`.** Claude writes `"found": false` only if no search result shows that the trial exists. A record with many empty fields does not meet that condition when some result confirms the trial.